**Troubleshooting: missing, shortened or redacted attributes in Claude Code OpenTelemetry events**

*A `claude_code.tool_result` event has no `request_id`.* This attribute identifies the API response that held the tool call, or the Code Mode code that made the call, and it needs Claude Code v2.1.310 or later. Even on a recent version it is absent in two cases: the response had no request ID, or no API response contained the call or its code.

*`tool_parameters` is missing.* Set `OTEL_LOG_TOOL_DETAILS=1`. The JSON string then shows `mcp_server_name` and `mcp_tool_name` for MCP tools, `skill_name` for the Skill tool, and `subagent_type` for the Agent tool or the legacy Task tool.

*MCP names show up although the flag is off.* That is expected for Claude Desktop's in-process servers in sessions it owns, where the server and tool name pair is included regardless.

*`git_commit_id` is short.* With tool details on, a successful Bash `git commit` records the full SHA only when the commit is the HEAD of the session's working directory; otherwise git's abbreviated SHA is used. A missing `git_branch` means a detached HEAD.

*`tool_input` looks cut off.* Values longer than 512 characters, deep nesting and large collections are truncated, and the whole payload is held to about 4 K characters. From v2.1.332, the `message` argument of `SendUserMessage` and of Cowork's `mcp__cowork__send_user_message` reads `<N chars; not recorded>` unless response text is logged, for example with `OTEL_LOG_ASSISTANT_RESPONSES=1`.

*`marketplace.name` says `"third-party"` on `claude_code.api_request`.* A mod from outside the official marketplace and built-in bundle called `$.model`. Setting `OTEL_LOG_TOOL_DETAILS=1` lifts the redaction. The attribute sits with `agent.name`, `skill.name`, `plugin.name`, `mcp_server.name` and `mcp_tool.name`, which attribute the request.